"Re-get After State Changes" is one of the practical rules for the Zoom Windows Meeting SDK in the Zoom plugin's singleton-hierarchy guide, found in Anthropic's knowledge-work-plugins repository. It concerns controllers, the feature objects returned by getters on the meeting service, such as `meetingService->GetMeetingAudioController()`. After the client joins or leaves a meeting, the app should call those getters again, because pointers obtained earlier may be invalid.